In the memo template of the `fto-triage` skill (freedom-to-operate triage, ip-legal plugin of Anthropic's claude-for-legal repository), Subject records the product, process or feature, the technical detail relied on, the jurisdictions in scope (make, use, sell, offer, import, per § 271) and timing: pre-launch, near-launch or shipping. Search scope records the databases searched, the query or approach, the date window, the jurisdictions covered and what wasn't searched. Examples of the last item are named-assignee sweeps, standards-essential patent (SEP) declarations, non-practicing entity (NPE) portfolios, design patents and foreign equivalents.